An invoice-processing tool uploads PDFs to Claude Platform on AWS. To keep its IAM policy short, the developer allowed `aws-external-anthropic:*File`. Now the screen that lists uploads fails, and a teammate notices that the same pattern reaches user profiles.

Both effects follow from how the suffix is matched. The pattern catches `CreateFile`, `GetFile` and `DeleteFile`, but `ListFiles` ends in "files" and falls outside it. IAM compares action names without regard to case, and "Profile" ends in the letters "file", so the pattern also matches `CreateUserProfile`, `GetUserProfile`, `UpdateUserProfile` and `DeleteUserProfile`.

To allow or deny the Files API alone, spell out its four actions:

```text
aws-external-anthropic:CreateFile
aws-external-anthropic:GetFile
aws-external-anthropic:ListFiles
aws-external-anthropic:DeleteFile
```

This list restores the upload screen's permission and leaves user profile actions out.